Receiving a tunnel's requests and managing a tunnel's certificate authorities (CAs) are separate permissions in Claude Enterprise MCP tunnels, and each has its own token. Joining the tunnel as a client and taking its traffic calls for the connect token, kept current by swapping in a fresh one that an Owner creates. Adding, viewing, or revoking CAs through the setup component calls for the setup token, whose upkeep is revocation by an Owner after setup.